The Building blocks code-along in Anthropic's `anthropics/cwc-workshops` repository is made of six programs, each a single Python file written against the plain Messages API. No framework is involved, and nothing needs setting up beyond the SDK. Every program follows the same four steps:

1. Run the file.
2. Read what it printed, guided by the README's "Watch for" note.
3. Change the one line marked `CHANGE ME` near the top.
4. Run it again.

Each step stands alone, so a participant can skip to the next file at any time.